**Recipe: a token report covering every dream in a workspace**

Suppose you want to total the tokens spent on dreams, the Claude Managed Agents jobs (research preview) that rebuild a memory store from past sessions. Dreams are billed at standard API token rates for the selected model, and each dream's `usage` reports its totals. This recipe uses the Python SDK.

```python
total_in = total_out = 0
for d in client.beta.dreams.list(limit=100, include_archived=True):
    total_in += d.usage.input_tokens
    total_out += d.usage.output_tokens
    if d.status == "failed":
        print(d.id, d.error.type)
print(total_in, total_out)
```

**Include archived dreams.** By default the list holds only non-archived dreams, newest first. An archived dream is still readable by its ID, but it appears in a listing only when `include_archived` is `true`.

**Choose a page size.** `limit` defaults to 20 and accepts at most 100, and the `page` cursor moves through further results.

**Treat some rows as provisional.** A `running` dream's `usage` keeps updating as work progresses. A dream that was just canceled might also report changing numbers for a few seconds while in-flight work winds down, so poll it with `client.beta.dreams.retrieve(d.id)` until `usage` is stable before recording a final figure.

**Read the failure column.** `timeout` says the pipeline exceeded its runtime budget, and `internal_error` marks an unclassified pipeline failure. `memory_store_org_limit_exceeded` means the organization reached its memory-store cap while the pipeline was provisioning working storage. The known types are not an exhaustive set, so the script prints whatever value arrives.

Archiving a dream leaves its output memory store untouched, so a short default list does not imply that old output stores are gone. Those are managed through the Memory Stores API.